**Building a helper that assembles `github_repository` resources (Python, Claude Managed Agents beta)**

An internal tool that lets users pick a repository for a Claude Managed Agents session can avoid bad input by constructing the resource itself. The resource has five fields. `type` (always `"github_repository"`) and `url` are required, while `authorization_token`, `mount_path` and `checkout` are optional.

```python
def repo_resource(owner, repo, token=None, mount_path=None, branch=None, sha=None):
    resource = {
        "type": "github_repository",
        "url": f"https://github.com/{owner}/{repo}",
    }
    if token:
        resource["authorization_token"] = token
    if mount_path:
        resource["mount_path"] = mount_path
    if sha:
        resource["checkout"] = {"type": "commit", "sha": sha}
    elif branch:
        resource["checkout"] = {"type": "branch", "name": branch}
    return resource
```

The helper takes an owner and a repository name instead of a pasted URL because only one form is accepted: `https://github.com/<owner>/<repo>` over HTTPS, with no `.git` suffix. An SSH address or any other form draws an `invalid_request_error`. The caller should therefore pass `repo` without a trailing `.git`.

Optional keys are added only when the caller supplies them, so the platform's defaults apply otherwise. With no `mount_path`, the clone lands in `/workspace/<repo-name>`. A custom value names a directory under `/workspace`, such as `"/workspace/repo"`. With no `checkout`, the session gets the repository's default branch. When the caller gives both a branch and a SHA, this helper chooses the commit.

A version in another SDK changes the names. Java and PHP write `authorizationToken` and `mountPath`. C# and Go capitalize `Type`, `AuthorizationToken`, `MountPath` and `Checkout`, and they differ from each other on the URL field, which is `Url` in C# and `URL` in Go.